The `main` verdict in the audit step of Anthropic's single-agent-loop-kit goes to whatever sits in front of the subagents: the router, orchestrator, intent classifier or planner. It gets its own row in the agent inventory because it is what becomes the single loop. According to the kit, its prompt is usually the longest in the system and holds the rules every team added. The audit also notes the "glue", the code that decides which agent runs, passes context between agents and stitches their answers together. Most glue goes away as subagents fold into the main agent.